**Adding a refresh token later**

Imagine your customers linked with the basic scope, `billing:attribution`, and you later find that the way your back end bills calls for a refresh token. Two changes get you one: turn on **Offline access** for your app, and request the extended scope. Asking an already linked customer for it produces a new connection between their Claude organization and your user profile, and the earlier connection is replaced. The extended scope in Linked billing, a Claude Platform OAuth beta, is `billing:attribution offline_access`.